**Q: Firewall allowlist for Claude Console sign-in in Claude Desktop on 3P? I have `api.anthropic.com` and figured that was enough.**

It isn't enough. For Claude Console sign-in, the browser-based login used when Claude Desktop on 3P sends inference to the Claude API, devices need to reach all of these:

- `api.anthropic.com`
- `platform.claude.com`
- `hcaptcha.com`
- `*.hcaptcha.com`
- `challenges.cloudflare.com`

If your users sign in to Claude Console with single sign-on, the devices also need three more hosts:

- `api.workos.com`
- `auth.workos.com`
- `sso.claude.com`

Both the bare `hcaptcha.com` entry and the wildcard `*.hcaptcha.com` entry are on the required list, so add each of them.